**How to handle a request for another month of posts with social-content-engine**

These steps follow the instructions that the social-content-engine skill, in Anthropic's small-business plugin, gives Claude when a returning owner says something like "Give me another month of posts."

1. **Open the existing calendar first.** The skill extends the calendar and does not rebuild it. Claude reports what has been published since the last run, what remains scheduled and where the gap begins, then proposes to continue from that gap and checks the cadence. The skill's gotchas file gives this example:

```
Open the existing calendar first, then report:
  Published since last run: 6 posts (Jun 2 – Jun 24)
  Still scheduled:          4 posts (through Jul 6)
  Gap starting:             Jul 7

"I'll extend from Jul 7. Same cadence, three a week?"
```

2. **Read `../../../shared/voice-profile.md` before writing any caption.** Claude anchors on the profile's never-dos, the things the owner's writing avoids, ahead of each caption and not only the first. With no profile on file, Claude builds one from the owner's own posts and confirms it before drafting at volume. The gotchas file names voice fidelity as the stated adoption barrier: a caption that sounds like a brand account drives owners away, where wrong graphics do not. The profile is shared so that one correction holds across every skill.

3. **Look up each price again.** Any post that names a number needs a fresh read of Shopify's `variants[].price`, because prices change between sessions and a public error cannot be quietly fixed once people have seen it. If the connector supplies nothing, Claude says the price is unavailable and asks.

4. **Check before claiming a markdown.** The wording "was X, now Y" is permitted only when `compare_at_price` exists and is genuinely higher than the current price.